**Do you create the EFS bucket and its key yourself on Google Cloud?**

A bucket, the `HSM` Cloud KMS key that encrypts it, a set of custom roles and access grants for Anthropic's accounts all appear in your Google Cloud project when you apply a single file, so you supply a new bucket name and let the apply create the bucket. After the same apply, the bucket is prepared for Transcripts and Safety Cases. The file responsible is the Terraform setup file for customer-owned storage in Enterprise Frontier Safeguards (beta), which the Claude Console provides for download.